**Host polling and secret handling for a remote MCP server**

Hosts poll a server's health check, and for that reason a remote MCP server should expose the check at its own endpoint instead of using `/mcp` for it. Secrets should never be hardcoded; the server reads them from environment variables. These two rules sit next to each other near the end of the deployment checklist in `remote-http-scaffold.md`, a reference of the `build-mcp-server` skill in Anthropic's `mcp-server-dev` plugin.